The MCP Server Card Working Group, part of the Model Context Protocol community, has three concrete things to define under its charter. It must settle what constitutes an MCP Server Card, it must specify the standardized document format that every Server Card has to follow, and it must describe how a client discovers the Server Card that belongs to a given MCP server.